To justify a change in a marathon-coaching chat, a developer replays isolated saved requests, once with the full history and once with only the runner's newest message. Caching is switched off in the older version.

That comparison can't evaluate a Claude API message thread, the feature that lets each call after a conversation's first send only its new messages. Each of those later calls, called a continue, needs the previous response's ID, so standalone requests don't exercise it. Whole conversations have to be measured, either on an eval (the app's test set) or in the application's own timing.

Prompt caching must also be on in both the threaded and unthreaded versions. A thread caches nothing and the model still reads the whole conversation, so the number worth knowing is what the thread adds on top of caching.